**A newly launched model works for colleagues on the Anthropic API, but Claude Code on our third-party provider says `Model '...' not found`. I copied the full ID carefully. What now?**

Check that ID against your provider's model catalog. A newly launched model can be available on the Anthropic API before your provider or region offers it, so careful copying doesn't guarantee that your endpoint has the model.

To get working again, run `/model` with no argument and choose from the models available to your account. Your colleagues on the Anthropic API have one more option, which is a model alias such as `sonnet` in place of a full ID.